**When Claude Code moved Bedrock users to Sonnet 4.5**

Sonnet 4.5 did not become the Bedrock default for Claude Code right away. In 2.0.1, the change of default model setting to Sonnet 4.5 was skipped for Bedrock and Vertex. An earlier release, 1.0.88, had set Sonnet 4 as the default Sonnet model on Amazon Bedrock. The Bedrock default was eventually set to `global.anthropic.claude-sonnet-4-5-20250929-v1:0`, and the release that made that update was Claude Code 2.0.8.